A data analyst named Tomasz has been given his company's gateway address and wants the Claude desktop app to send requests through it. His IT department has not pushed any such setup to his laptop, and he cannot find an obvious field for the URL.

The Claude desktop app reads routing for an LLM gateway (the proxy an organization runs in front of the model provider) from its third-party inference configuration. When the organization hasn't deployed that configuration, Tomasz can enter it himself:

1. Select **Help > Troubleshooting > Enable Developer Mode**. The app restarts and gains a **Developer** menu.
2. Select **Developer > Configure Third-Party Inference**.
3. Enter the gateway base URL. The credential and the remaining fields are explained in the desktop gateway docs.